BlockchainQuery is a plugin listed in the Claude marketplace. It gives Claude real-time access to blockchain data across 60+ networks, and it does so through Pocket Network's decentralized RPC (remote procedure call) gateway. The plugin's listing describes its lookups as live and says they are "powered by Pocket Network's decentralized RPC infrastructure." An Add to Claude link appears on the marketplace page for the plugin.